Claude for Google Workspace, the beta add-on from Anthropic, lets users turn workflows into skills. A skill here is a saved process: when a process works, the user saves it as one. The user's team then runs it the same way in Google Docs, Google Sheets and Google Slides.